Kenji writes the error messages for a museum's virtual-tour app, a Windows program that embeds Zoom meetings. Staff have reported login failures numbered 3 and 10, and he wants each message to say what actually went wrong.

Both are `AuthResult` codes from the Zoom Windows SDK, delivered to `onAuthenticationReturn`, and both concern the JWT (JSON Web Token) used to authenticate. In the table given by the Zoom plugin's authentication guide, in Anthropic's knowledge-work-plugins repository, code 3 is `AUTHRET_JWTTOKENWRONG`. It means the JWT is invalid, and the solution is to regenerate the token. Code 10 is `AUTHRET_JWTTOKENEXPIRED`, which means the JWT has expired; the solution there is to generate a fresh token.

Kenji can therefore word the message for 3 as an invalid token and the message for 10 as an expired one, with both telling staff that a new token is needed.